Agents in Claude Managed Agents are versioned, so a developer starting a session can choose between the newest configuration and a particular one. Running on the latest version takes only the ID as a string, for example `"agent_abc123"`. Holding the session to a specific version takes an object with `type` set to `"agent"`, plus `id` and `version`. Either value goes in the `agent` parameter, as in this pinned TypeScript call to the beta SDK:

```ts
const session = await client.beta.sessions.create({
  agent: { type: "agent", id: agent.id, version: agent.version },
  environment_id: environmentId,
});
```